**Fact-checking in the Multi-Agent Research System**

Anthropic's GitHub repository anthropics/claude-agent-sdk-demos includes a multi-agent research system in which a lead agent coordinates specialized subagents that research a topic and produce a PDF report. Among its slash commands, which are typed as a name with a leading slash followed by an argument, is `/fact-check <claim>`. Its purpose is to fact-check claims or verify information, and its definition lives in the file `research-agent/.claude/commands/fact-check.md`.

The command's prompt sets out a verification process in five numbered steps:

1. Claim decomposition
2. Source search
3. Verification assessment
4. Context analysis
5. Source quality evaluation

Decomposition comes first, before any evidence is gathered. At this stage Claude is told to do three things: split the claim into components that can be verified, pick out the key facts that need checking, and record any ambiguities in the claim. The later steps build on that split. Both the source search and the verification assessment are carried out component by component, so a claim with several parts is researched and judged in pieces.

The two remaining steps look at other questions. Context analysis examines what the claim leaves out, while source quality evaluation rates the sources themselves.

After the process and a template for the final report, the prompt ends with two short instructions to Claude: "Be rigorous and objective. Acknowledge uncertainty where it exists."